Measurement runs, the timed calls that show whether a latency change shortened a wait, are real Claude API requests and spend real money. For that reason `/claude-api latency-optimize` states their expected cost and asks for approval first, unless the user already named a budget, which covers every run inside it and nothing beyond. The size of that budget limits what can be learned. A small one buys directions with rough sizes, and the report should say so.